**Q: Is there one official tool I have to buy before I can evaluate prompts for Claude?**

No. Prompt evaluation workflows, which score how well a prompt performs, can be assembled in many different ways, and various open source and paid tools are available for them. The Claude Academy course "Claude with Google Cloud's Vertex AI" concentrates on the core five-step process: draft a prompt, create an evaluation dataset, feed the prompts through Claude, feed the responses through a grader that scores them, then change the prompt and repeat. Understanding that process lets you start small and scale up as needed. The course's own example uses only three test questions, while real-world evaluations might use tens, hundreds or even thousands of records.